C2SP signed note (https://c2sp.org/signed-note), together with C2SP tlog-tiles (https://c2sp.org/tlog-tiles), supplies the wire formats for the tiles, entry bundles and checkpoints of Anthropic's Access Transparency transparency log, which is in beta. A checkpoint is a short signed statement that commits to every entry so far through a Merkle tree hash. Tiles are static, cacheable units of hashes and entries from which clients can compute proofs on their own. Endpoints and response shapes can change during the beta.